**Worked example: one Twilio bug, two causes, 29 more instances**

This case comes from Michael Carpenter of Twilio, who described it in Anthropic's customer Q&A about the Feature Factory, the development system he built with Claude Code. The Q&A does not name the Claude model version he used.

**Background.** Carpenter holds that production Twilio work is hard because the surface area spans dozens of products and thousands of parameters, and because failures are often silent. A misconfigured webhook just doesn't fire. A failed call can read as completed when the parent call completed and the child call never answered. A recording callback with a relative URL produces an error in the debugger, where no one looks.

**Symptom.** Early in the project, a Twilio function was throwing errors.

**First cause.** Carpenter found a response body being passed as an object instead of a string, which crashes the serverless runtime. He fixed it.

**Second cause.** The alerts kept firing, because an unrelated bug was producing the same error code.

**Broad search.** With both root causes understood, Claude searched the entire codebase using a single regex and, in seconds, found 29 more instances of the same pattern across different files. Carpenter called them latent bugs waiting to fail the same way in different functions at different times. A human, he said, would have fixed the one failing function and moved on.

**A related catch.** Carpenter was also surprised by Claude's pushback in these sessions. It would say "this approach has three problems" and cite evidence from the codebase. It also caught a check that tested whether a property existed when the property was always present, so its value needed checking instead. He called this "a colleague with perfect memory and infinite patience," not autocomplete.